**Q: So in the 3-statement-model skill's credit check, the Upside case should have the highest number on every metric?**

A: Not on leverage. The credit metric hierarchy check in the 3-statement-model skill, from Anthropic's anthropics/financial-services repository, validates that the Upside scenario shows the strongest credit profile, and strongest means lowest where leverage is concerned. Leverage should run Upside < Base < Downside, because lower is better. Coverage and liquidity go the other way, each running Upside > Base > Downside, because higher is better. If debt covenants are known, Claude is also told to add explicit compliance checks that compare actual metrics to the covenant thresholds. This credit analysis is performed only when the user prompts for it or the template explicitly requires it.